`usage` is a dict on the Python Agent SDK's `ResultMessage` that reports tokens for the main agent loop only. It excludes subagent calls and other nested or auxiliary model calls, and in streaming input mode its values are per-turn. When present, its keys are `input_tokens`, `output_tokens`, `cache_creation_input_tokens` (tokens used to create new cache entries) and `cache_read_input_tokens` (tokens read from existing entries). For token and cost accounting, prefer `model_usage` on the same message.